**Is `session.status_idled` a typo? Everywhere else in Claude Managed Agents I see `session.status_idle`.**

Both spellings are real, and they belong to different delivery channels. In Claude Managed Agents (beta), `session.status_idle` is the event type on the session event stream. It means the agent finished its current task and is waiting for input. `session.status_idled`, with the final "d", is the name that a webhook subscriber matches for a session going idle.

| Channel | Event type to match |
| --- | --- |
| Session event stream | `session.status_idle` |
| Webhook | `session.status_idled` |

Webhook event types have their own list, separate from the stream's, and some names differ between the two. When you write a webhook handler, take each name from the webhook list.